While building a tutoring site in Claude Code, Marco sees a long list of tools with double underscores in their names. He wants to know which one looks up Anthropic's current API documentation, so he can name it in his project instructions.

He is looking for a tool of the Claude Platform docs MCP server, the recommended way to read current Claude Platform docs. In Claude Code, the full name of such a tool starts with `mcp__` followed by the name of the server. An example is:

```
mcp__claude-platform-docs__search_docs
```

Here the server name is `claude-platform-docs` and the tool is `search_docs`. The server portion is the part to inspect, because a tool counts as this server's only when its server's name contains `claude-platform`. An entry ending in `search_docs` under a server name without that string belongs to some other server.